**Object names in cma-sandboxes**

The `cma-sandboxes` Helm chart from anthropics/anthropic-cli gives its Kubernetes objects fixed names and does not prefix them with the Helm release name. Whatever a release is called, the dispatcher's objects are named `cma-dispatcher` and the sandbox objects are named `cma-sandbox`. The names are held constant because three things assume them: the dispatcher's defaults, the certificate's name and the fetch container's URL.